`"allow_package_managers": True` under `limited` networking opens the package registries and code hosts to a Claude Managed Agents (beta) cloud sandbox. In a Python `config`, the setting reads:

```python
"networking": {"type": "limited", "allow_package_managers": True}
```

Its reach ends there. A host outside that group, such as `api.example.com`, stays closed to the sandbox until it is added to `allowed_hosts`, the list of hosts that `limited` mode permits.